**Q: In Konsole, Shift+Up just scrolls my window and Claude Code's effort level stays put. Is the shortcut broken?**

Your terminal is the likely cause. Some terminals, including Apple Terminal, Git Bash, and Konsole, don't always hand `Shift+Up` and `Shift+Down` over to Claude Code. When those keys scroll or do nothing, press `Ctrl+X =` to raise effort or `Ctrl+X -` to lower it, letting go of Ctrl before the second key.

If nothing changes, check the requirements. A Claude subscription or Anthropic API key needs v2.1.323 or later for `Ctrl+X`, in a session that fetches feature flags. Cloud providers need v2.1.354 or later, Fable 5.1 or later or Opus, Sonnet, or Haiku 5.5 or later, and `CLAUDE_CODE_DISABLE_EXPERIMENTAL_BETAS` not set. A Claude apps gateway has no shortcuts. Otherwise, pick a level with `/effort`.